# The plugin version object in the Claude Plugins API

When a Claude Enterprise organization uploads a Plugin version through Create Plugin Version, the response is a `BetaPluginVersion` object describing what was stored.

Four fields are never null: `type`, which is always `plugin_version`; `id`, the version's ID; `plugin_id`, the Plugin's ID; and `created_at`, an RFC 3339 timestamp. The other eight fields are nullable:

| Field | Content |
|---|---|
| `components` | What the version contains; null when not enumerated |
| `content_scan` | The version's content scan; null when not scanned |
| `created_by` | The uploader; null when not recorded |
| `description`, `display_name` | From the manifest; null when it declares none |
| `manifest_version` | The manifest's `version`, normalized |
| `reach` | `remote`, `privileged`, `contained`, or null |
| `release_notes` | As supplied; null when none were supplied |

`release_notes` echoes the optional form field of the same name, which holds up to 5,000 characters and is shown in the version history in claude.ai.

`manifest_version` is prepared for display. One leading `v` or `V` is dropped, and the remainder is returned only if it is 1 to 64 characters long, starts with a digit, and contains nothing but ASCII letters, digits, `.`, `+` and `-`. Thus `"v1.4.0"` comes back as `"1.4.0"` and `"latest"` as `null`.

`description` can exceed the 500-character limit that applies to `description` in an uploaded manifest. A description that the manifest takes from a `SKILL.md` is cut to its first 500 characters. If the manifest's description is the first 500 characters of exactly one distinct skill `description` in `components`, the API returns that skill `description` instead.